**I'm writing a parser for the response from the Claude API's Run Deployment Now call. Which top-level keys show up in a 200?**

The example 200 response of the beta endpoint `POST /v1/deployments/{deployment_id}/run` has eight top-level fields:

- `id`
- `agent`
- `created_at`
- `deployment_id`
- `error`
- `session_id`
- `trigger_context`
- `type`

In that example, `type` holds the value `"deployment_run"` and `created_at` holds a timestamp, `"2019-12-27T18:11:19.117Z"`. Three of the fields, `agent`, `error` and `trigger_context`, are nested objects rather than strings. The whole payload is a `BetaManagedAgentsDeploymentRun` object, the record of a single deployment execution.